**User profiles as billing identifiers**

User profiles are records that a developer keeps in their own Claude organization, each standing for one customer. In Linked billing, the Claude API beta for charging requests to a customer's Claude organization, a request that bills a customer includes the profile's ID, and Anthropic reads that ID to determine whom to bill. The Python SDK creates a profile like this:

```python
client = anthropic.Anthropic()

profile = client.user_profiles.create(
    name="Example Customer Inc.",
    external_user_details={"reference_id": "cust_2abc3def"},
)

print(profile.id)
```

Every create request makes a new profile, so store the ID with the customer's record. If Anthropic has limited the developer's organization to billing customers, the request also needs `"access_type": "passthrough"`, or the profile can't be billed.